The Felt MCP (Model Context Protocol) server gives Claude several ways to work on maps, as the Felt Maps listing on the Claude marketplace describes. Claude can build and style map layers using Felt Style Language, abbreviated FSL. It can also upload files, manage annotations such as pins and polygons, and share maps.